**Design note: Claude Cowork for the legal and operations teams**

*Goal.* Both teams want Claude Cowork to act inside the tools they already use and to follow their processes.

*Starting point.* We begin with Anthropic's ready-made plugins, which it publishes for common roles such as Sales, Product, Legal and Operations. Each plugin pairs the connectors a role relies on with skills for its core workflows.

- The Legal plugin connects Box, Egnyte, DocuSign, Slack and Atlassian. Its skills cover contract review, NDA triage, signature requests and vendor checks.
- The Operations plugin connects Jira, Asana and Notion. Its skills cover vendor reviews, process documentation, change requests and capacity planning.

*Why connectors matter here.* A connector plugs Claude into a system where the work already is, which can be Slack, Salesforce, Microsoft 365, Jira or an internal company tool. Access runs in both directions. With a connector enabled, Claude reads the data it needs to understand a task and can write back, so an operations task can end with an updated ticket and a legal task with a saved file or a post to a channel.

*Rules versus processes.* Instructions are background rules that Claude follows on every task, so preferences about tone or formatting go there. A Skill serves one specific kind of task, loads only when relevant and can be shared with teammates. The operations team's quarterly office-supply reconciliation is a repeatable process and will therefore be written as a Skill.

*Fallback.* If either ready-made plugin turns out not to have what a team needs, we will build a plugin from scratch.